**Skills enabled on claude.ai: do they reach Claude Desktop's Code tab?**

I've turned on a few skills for my claude.ai account, and I also have some in `~/.claude/skills/`. Which set do I get in a local session, and which in a cloud session?

**Answer:** A local session normally gets both: your personal skills from `~/.claude/skills/` plus the skills enabled for your claude.ai account. The exception is when your organization sets `disableSideloadFlags`, in which case local sessions don't load the claude.ai account skills.

A cloud session works differently. It loads the skills enabled for your claude.ai account instead of `~/.claude/skills/`, so a skill that exists only in that folder won't appear there. The `disableSideloadFlags` exception covers local sessions only.